# Three mistaken beliefs about renewals in self-hosted Claude Managed Agents

Each of these concerns a Kubernetes install made with the `cma-server` and `cma-sandboxes` Helm charts. The dispatcher is the component that polls the server for work and gives each session a sandbox pod.

**"The log tells me as soon as I can renew the environment key."** The two periods differ. An environment key lasts 365 days, and the server chart's `helm upgrade` can replace the charts' own key from 60 days before expiry. The warning `environment key is within 30 days of expiry`, which the server logs on each request that uses the key, begins only at 30 days.

**"`helm upgrade` is the whole renewal."** It stores a new key in the Secret, but the dispatcher has to restart to read it. The renewal is a pair of commands, run from the top directory of the installed release's archive at least once in the key's last 60 days:

```bash
helm upgrade cma-server kubernetes/server/chart --namespace cma-server -f cma-server-values.yaml --wait
kubectl -n cma rollout restart deployment/cma-dispatcher
```

**"The dispatcher's certificate follows the key's schedule."** The certificate is valid for 825 days and has a separate procedure. Return to the install step named "Create the sandboxes' namespace and certificate," and run its `openssl` command again, along with the two `kubectl` commands that follow it. Do this before the certificate expires.

The two procedures share only their ending. The certificate renewal also finishes with a dispatcher restart:

```bash
kubectl -n cma rollout restart deployment/cma-dispatcher
```